**Briefing: Finance Workflows in the Claude for Small Business Plugin**

*Scope.* Claude for Small Business, a plugin in the Claude marketplace, includes commands and skills that cover a company's cash, books, bills, payroll, and taxes.

*Seeing where the business stands.* Two tools produce one-page summaries. The `/monday-brief` command gathers cash, sales, pipeline, the owner's calendar, and the one thing that most needs the owner onto a single page. The `business-pulse` skill writes a cross-functional snapshot for owners of small and medium businesses (SMBs). Its cash position comes from the ledger, which can be MYOB, NetSuite, QuickBooks, Xero, or Zoho Books, and its sales trend comes from PayPal, Square, or Stripe.

*Closing the books.* `/close-month` reconciles the books against the business's payment processors and writes the close packet that goes to the accountant.

*Paying people.* `/plan-payroll` does three things: it checks that the cash will be there, it chases overdue invoices, and it prepares the payroll run. The owner is the one who submits the run.

*Bills, stock, and taxes.* Three further commands divide this work. `/pay-the-bills` handles bills, `/restock` handles reorders, and `/tax-prep` handles quarterly taxes or 1099s. The `ap-processor` skill works the bill pile end to end. It reads bills and vendor statements out of the accounts payable (AP) inbox, or from PDFs and phone photos that the owner uploads, and extracts the vendor, amount, due date, and line detail.